**Stopping the browser from opening when the MCP Inspector starts**

Two things happen when the MCP Inspector, used to test Model Context Protocol (MCP) servers, starts in its default Web mode: a URL with a per-launch API token appears in the command's output, and the browser is opened at that address. Someone who does not want the browser opened for them can switch off that second step. The setting for it is `MCP_AUTO_OPEN_ENABLED`, and the value that disables opening is `false`.